**I'm starting a C# tool that removes old Slack channels from Claude Tag. What has to happen first, and is it the same for every organization?**

Begin by finding the channel's `slch_` ID and turning Claude off in it. The setting is `enabled`, spelled `Enabled` in the C# and Go SDKs, and you set it to `false`. To protect channels in use, the Claude Tag API usually refuses a removal while Claude is on.

One group skips half of the step. An organization with a restricted compliance configuration, such as zero data retention, only finds the ID. It can't change the setting, and removal works for it even while Claude is on. The Claude Tag API is a beta for Claude Enterprise organizations, and removals are irreversible.